# How to get a refresh token for a customer who is already linked

This procedure applies to Linked billing (beta, Claude API), in which customers pay for Claude usage in your product through their own Claude organization after approving your OAuth app. A customer's access token expires within 1 hour. A refresh token gets new access tokens without asking the customer again, but customers who linked while **Offline access** was off don't have one.

1. In the Claude Console, open the app's **Permissions** tab and turn on **Offline access**. This lets the app ask for the `offline_access` scope.
2. Have the customer approve again, and request both scopes:

   ```
   billing:attribution offline_access
   ```

3. Exchange the one-time code as usual. The exchange returns a new connection ID. Overwrite the connection ID that you stored for this customer.

**What step 2 involves.** To approve again, the customer goes through the same approval that they saw when they first linked. Reuse the customer's existing user profile, and leave the current link in place: there is no unlink beforehand. This is different from linking again, a separate procedure whose cases are covered in the "Link a customer again" guide.

**If step 2 fails with `invalid_scope`.** There are two scope-timing explanations to check. `auth.claude.com` rejects a pushed authorization request that names a scope the app lacks, so confirm that **Offline access** really is on. If it is, you may have sent the request within a few minutes of step 1, before the scope change arrived at `auth.claude.com`. Pause for a few minutes and resend the request.